# Decision Guide: What to Check on Transfers, Health Data and Consent Flows

The Privacy Currency Watch is a reference file in the privacy-legal plugin (Privacy Counsel Plugin) of Anthropic's claude-for-legal repository, last verified on 2026-05-10. This guide matches the subject of a review to what the file reports and advises.

**Does the matter rely on the EU-US DPF (Data Privacy Framework)?** Confirm that it is still valid first. The file dates its entry into force to July 2023 and notes that it is subject to Schrems III litigation.

**Is the UK or Swiss arrangement involved?** The UK-US Data Bridge has been in force since October 2023, and the Swiss-US DPF since September 2024, according to the file.

**Does a cross-border transfer rest on an adequacy decision?** Consult the EU Commission's current adequacy list. This advice covers any such transfer.

**Is health data in scope?** Verify how far the Health Breach Notification Rule currently reaches. The file describes the FTC's reading of the rule as expansive and names the GoodRx, BetterHelp and Premom settlements as examples.

**Could a consent flow be confusing?** Find out where FTC enforcement currently stands. Under the heading of dark patterns, the file records the FTC's pattern of treating confusing consent flows as deceptive.

These entries appear in the file because they are among the areas most likely to have moved since model training. The plugin's outputs on such points are drafts for attorney review, and a lawyer reviews, verifies and decides.